Claude Sonnet 5.6 has a reliable knowledge cutoff of October 2026, and its training data cutoff falls in that month too. The reliable knowledge cutoff is the date through which a model's knowledge is most extensive and reliable. Claude Opus 5.6 shares the October 2026 date. Claude Fable 5.2 and Claude Haiku 5.5 stop earlier on this measure, at June 2026, which puts them four months behind Sonnet 5.6 and Opus 5.6.